Take a scheduling assistant on the Claude API that sends a long system prompt stamped with a request ID, plus the schemas for all of its tools, on each call. Someone estimating its input cost from the code would record the size of that prompt and those schemas, flag the request ID as dynamic content (a timestamp would be flagged too), and question whether each call uses the full tool set. These are the prefix and tools checks of a cost profile.